**Q: My agent updates a one-line progress counter inside its system prompt every turn. It's tiny, so most of the prompt cache survives, right?**

No, a small edit there can cost you the entire cache. On October 20, 2026, Anthropic tested a cached conversation of about 101,000 tokens on the Claude Messages API, using Claude Fable 5.1, Claude Opus 5.5, Claude Sonnet 5.5, and Claude Haiku 5.5. The setup had the 5-minute cache, a cache breakpoint on the 20,000-token system prompt, and automatic caching. Inserting 25 tokens into the system prompt read nothing from the cache and wrote all 101,000 tokens again. Position made no difference: the front and the end of the system prompt gave the same result. When a conversation sends an earlier thinking block back, that edit can also get a 400 error on these models.